**Retrying once the blocker for a Claude Code watch is gone**

You've removed the cause that stopped Claude from following your pull request, and now the watch has to be started. Two questions settle the command. Did the message tell you to run `/ship` again, or does the branch lack a pull request on GitHub? A yes to either means typing `/ship`. Otherwise you can skip a repeat review: make sure that a pull request exists, opening it yourself if needed, and type `/steward`. Whichever you pick, a base branch named the first time has to be included again.